**Two retries on another model, only one credited**

An application retries two refused turns on a different model and gets fallback credit for just one. With the Resumable Messages beta enabled on those Claude API requests, the token can explain the gap. A refusal that supplies no token earns no fallback credit when the turn is started over elsewhere. A refusal that does supply one carries the same credit that a fallback credit token would give. The token doing that job is the resumption token, which takes the fallback credit token's place.